Listing only the memory stores created within a time window takes two String arguments in the Anthropic Terraform provider. The lower edge of the window keeps stores created at or after a time, and the upper edge keeps stores created at or before a time, with each edge counting as inside. On the `anthropic_beta_memory_stores` data source, these are `created_at_gte` and `created_at_lte` respectively.

```hcl
variable "window_start" {
  type = string
}

variable "window_end" {
  type = string
}

data "anthropic_beta_memory_stores" "window" {
  created_at_gte = var.window_start
  created_at_lte = var.window_end
}
```